"Which of our proposals are still hanging?" asks a honeymoon specialist who has lost track after a busy month. Some couples never replied, one asked for a different hotel, and he suspects that a few drafts were never sent.

In the itinovo CRM plugin from the Claude marketplace, the follow-up-open-quotes skill answers that question. The plugin lets travel businesses work on the itinovo CRM by talking to Claude. According to its listing, the skill finds the quotes in itinovo still waiting for an answer, in five states: sent and not answered, opened, with a change request, expired, or drafts left unsent.

For each quote found, the skill proposes the next step, such as a follow-up task. The silent couples, the request for another hotel and the forgotten drafts all fall within those five states.